# Built from scratch or from a template: how Anthropic's pptx skill treats each

Anthropic's pptx skill, found in the anthropics/skills repository, gives Claude some rules that differ depending on where a PowerPoint deck came from.

| Concern | Deck built from scratch | Deck built from a template |
|---|---|---|
| Font sizes | Body text stays at 14pt or above and captions at 10pt or above | The template's own sizes are matched, as with any existing deck |
| Content check | Look for missing content, typos and wrong order | Do the same, then search for leftover placeholders |
| File check | Run the validator alone | Always add `--original` |

In both cases text must never be cut off or spill past its shape. When a new deck reaches the size floor, the remaining options are cutting words, enlarging the container or splitting the slide.

Content QA uses the first command below for any deck. Template work adds the second, and every match it finds has to be fixed before success is declared.

```bash
python scripts/slide_text.py output.pptx
python scripts/slide_text.py output.pptx | grep -iE "\bx{3,}\b|lorem|ipsum|\bTODO|\[insert|this.*(page|slide).*layout"
```

File QA differs by one flag.

```bash
python scripts/office/validate.py output.pptx                      # built from scratch
python scripts/office/validate.py output.pptx --original src.pptx  # built from a template
```

The flag exists because the XSD, the XML schema used for validation, may reject parts of the template itself. Without a baseline those failures appear to be the author's, and they can conceal a real regression. With `--original`, errors that the template already had are suppressed in the schema and slide checks. Relationship, content-type and chart checks, which the skill calls structural, disregard the flag. They report problems inherited from the template regardless, and the skill says to read those on their own merits.